**REVIEW.md (anthropic-sdk-csharp): CLAUDE.md violations and unlisted public names**

The `REVIEW.md` of anthropics/anthropic-sdk-csharp, the repository of the official Anthropic SDK for C#, opens its list of Important findings with two items. The first is a violation of the repository's `CLAUDE.md` file, and the reviewer is told to quote the rule that was broken. The second is a new public name, parameter or option that the pull request (PR) description does not list. Both are reported as Important, as functional bugs are.